Staff at a lab services company have installed assorted add-ons in Claude Desktop over the past year. Noor, who manages their computers, has been removing them by hand, only to find new ones the following week. Her company is preparing Cowork (local mode) for the HIPAA configuration on Claude Enterprise.

Setting `isDesktopExtensionEnabled` to `false` in the Claude Desktop policy deals with both problems: desktop extensions that are already installed stop loading, and members can't install new ones. The policy is a set of settings that her device management tool installs on each computer. On macOS, the key goes in a configuration profile for the `com.anthropic.claudefordesktop` preference domain:

```xml
<key>isDesktopExtensionEnabled</key>
<string>false</string>
```

On Windows, the equivalent is `"isDesktopExtensionEnabled"="false"` under `HKLM\SOFTWARE\Policies\Claude`. Claude Desktop applies the key when it starts.